**Two different prices for 50 million cached tokens**

Reading 50 million tokens from the prompt cache costs $12.50 USD on one Claude Mythos version and $10 USD on the next. The gap exists because cache-read pricing is set per model, with no single figure covering all of them. The $12.50 total comes from the $0.25 USD per million rate of Claude Mythos 5.1, and the $10 total comes from the $0.20 USD per million rate of Claude Mythos 5.2.